Freeing a completely full disk under self-hosted Claude Managed Agents on Docker Compose means sacrificing the volume of a session you can do without. Its name, shown by `docker system df -v`, follows the form `<project>-ws-<session-id>`. The session ID finds its container through `docker ps --filter label=cma-server.session=<session-id>`. Running `docker stop` on that container removes it as well, and the same treatment goes to any session still consuming space. The last command, whose deletion of the files can't be undone, is `docker volume rm <volume-name>`.